**Credentials for the requests of a message thread**

Message threads on the Claude API (beta) accept continue requests from the identity that created them. A request from another organization, workspace, user or service account gets a 404 `thread_not_found`. A thread created with a workspace key (legacy) stays with that key. Keep the workspace and the API key, user or service account the same from the first turn to the last. On Claude Platform on AWS, sign each request with credentials for the IAM role or IAM user that created the thread.